**Recipe: a very long, fixed-format response from Claude in C#**

*Goal.* Generate a large product catalog as structured data in one Messages request with the Anthropic C# SDK, using `claude-opus-5-6`.

*Step 1: raise the output ceiling.* On the ordinary `client.Messages` path, set:

```csharp
Model = "claude-opus-5-6",
MaxTokens = 128000,
```

Send the request through the streaming path. Output of 128k tokens is native on Claude 4+ models, so this step involves no `output-128k-*` beta header and no types from the beta namespace.

*Step 2: end the input on something other than an assistant turn.* A prefill is an assistant message placed last in the input so that the model continues from it. In C# that is a trailing `AssistantMessageParam`, for example one holding just an opening brace to push the reply toward JSON. `claude-opus-5-6` falls under Opus 4.6+, which does not support prefill, and such a request comes back as a 400. The same rejection applies to Fable 5/5.1/5.2, Mythos 5/5.1/5.2, Sonnet 4.6+ and Claude Haiku 5.5. Let the catalog request finish with a `UserMessageParam`.

*Step 3: control the format with structured outputs.* On all of the models just listed, structured outputs are the replacement for prefill. The C# setting is `OutputConfig.Format`, the `Format` property of the request's `OutputConfig`.

*Result.* The request has a large `MaxTokens`, streaming delivery, a final user turn and a format set through `OutputConfig.Format`.